**Two questions in a pre-launch review**

Before a home-renovation estimator ships, a reviewer notices that it now continues long estimates after a pause. She asks which terms cover that capability, and whether the team's existing runbook for tool-related stops is still correct.

The capability is Resumable Messages on Claude Platform, enabled with the `resumption-2026-10-08` beta header. As a beta feature, it is provided under the customer's agreement with Anthropic, such as the Commercial Terms of Service, and under the Beta Services section of the Service Specific Terms.

The runbook needs revising. On a request that enables Resumable Messages, the resumption rules replace the steps that other features document for the same stop. A `pause_turn` response from server tools, for instance, is resumed with its resumption token when it has one, and the Claude API runs the calls still lacking results, apart from skipped calls.